A literacy coach will introduce a voice-based reading tutor to a doubtful staff next week. She expects the first question to be whether other teachers found that it really responds to what children say.

Anthropic's case study on Amira Learning includes a report on this for the company's tutor, Amira, which uses Claude for its comprehension dialogues. It says teachers have shared enthusiastic feedback about how effectively Amira engages with students and adapts to their needs in real time. Ran Liu, Chief AI Scientist at Amira, put it this way: "Teachers are amazed that Amira can understand and respond to their students appropriately. It makes students feel heard and provides excellent modeling of responses." The coach should note that this is Liu's account of teacher reactions, given on behalf of the company that makes Amira.